On Claude Platform on AWS, the Usage and Cost Analytics API answers for one region's workspaces per request. No single call returns an application's complete token or cost figures when its code uses several regions. The procedure is to list every region that the code uses, send the query once for each, and sum the results into one total.